"Manage costs and demonstrate ROI for Claude Code on Google Cloud" is an article that Anthropic published on October 27, 2026, inspired by a webinar held with Google Cloud. It proposes governing Claude Code spend through three levers. Control means guardrails that guide usage without over-restricting access or unintentionally blocking people. Track means granular oversight of where spend is happening, and where it will continue to go, before the bill arrives. Prove means identifying the value an organization gets from the tokens it spends and attributing exactly where that value comes from.